With async tools, a beta feature of Claude Managed Agents (header `managed-agents-2026-04-01`), a long-running custom tool no longer has to hold up everything else in a session. A custom tool is one whose code the client runs, such as a `deploy` step. While that call is still open, the client can send the agent another request, and the agent can work on it before the tool's result comes back. A release note drafted during a deploy is a typical case.